`usageTags` arrived in beta for third-party (3P) deployments with Claude Desktop v18.57950.1 on 2026-12-08. It provided tags, such as client, that people filled in on Cowork projects. The organization's telemetry collector received each project's tags together with its usage, so that administrators could see what a project cost.